A crossword-hint app keeps no record of its calls to Claude in Microsoft Foundry. When a subscriber complains about a broken hint from three weeks earlier, the developer has nothing to look at. She also cannot tell whether traffic really peaks on weekends. She decides to start keeping records and has to choose how far back they should go.

Anthropic recommends that Foundry customers log their activity on at least a 30-day rolling basis, meaning that the most recent 30 days or more are always kept. The purpose is to understand usage patterns and investigate potential issues, which matches both of her gaps.

She configures Azure's logging services within her own Azure subscription and can use Azure Log Analytics to query the request/response logs. Enabling logging does not give Microsoft or Anthropic access to her content beyond what billing and service operation require.